claude-md-improver, a skill of the CLAUDE.md Management plugin in anthropics/claude-plugins-official, assesses each CLAUDE.md file with a quick checklist of six criteria. Four are weighted High: commands/workflows documented (are build, test and deploy commands present), architecture clarity (can Claude understand the codebase structure), currency (does the file reflect the current codebase state) and actionability (are instructions executable rather than vague). Two are weighted Medium: non-obvious patterns (are gotchas and quirks documented) and conciseness (no verbose explanations or obvious info). Detailed rubrics are kept in `references/quality-criteria.md`.